**Q: New here. We queue up call transcripts, Claude summarizes them, and someone reads the summaries days later. Which `/claude-api` optimizer do I want?**

Use `/claude-api cost-optimize`, and look at Batch Processing. The deciding question is whether a person is waiting on the response. `/claude-api latency-optimize` exists to cut the time per completed task that people actually wait through, and in your pipeline nobody is waiting.

If you point the latency workflow at traffic like this, it will tell you so and refer you to `cost-optimize` and Batch Processing. Should the same application also have a part where users watch for a reply, that part is the workload to bring to `/claude-api latency-optimize`.